**HTTP 400 when removing a service account from a workspace**

A 400 status on a Claude API request to take a service account out of a workspace is the response for a workspace that has been archived, so the workspace's state is worth checking when that status appears. A membership that no longer exists does not cause it, since that case yields 200. The endpoint with this rule is Delete Service Account Workspace Member, `DELETE /v1/organizations/workspaces/{workspace_id}/service_accounts/{service_account_id}`.